Priya runs the build pipeline for a small mobile games studio. Her team's automated builds and deployments all go through TeamCity, and she has started using Claude for everyday engineering chores. She wants to know whether there is a ready-made way to let Claude work with that CI/CD system, so she can avoid wiring something up herself.

The Claude plugin marketplace on claude.com lists a plugin called TeamCity CLI. Its listing describes it as an agent skill for interacting with TeamCity CI/CD, and the skill does that work through the `teamcity` CLI, a command-line tool. That matches Priya's setup directly, since TeamCity is the system her builds already run on. The plugin's page is at https://claude.com/marketplace/plugins/teamcity-cli, where she can find an install option and a link to view the plugin's source.